**Beginner question: what exactly am I charged for when I use prompt caching with Claude?**

Two operations. A cache write is charged when content is first stored, and a cache read, also called a hit, is charged when a later request retrieves that content. Both are priced as multiples of the model's base input price: writes cost 1.25x (5-minute cache) or 2x (1-hour cache), and reads cost between 0.025x and 0.1x depending on the model. Prompt caching is worth using when the same large block, such as a system prompt, a document or a conversation history, would otherwise be reprocessed on every API call. Reusing the previously processed portion cuts latency as well as cost.